**Q: We've hooked some of our team's tools up to Claude. Does `/architecture` in Anthropic's Engineering plugin do anything extra with them?**

It does for two kinds of connector, and only when they are connected. With a knowledge base, written in the skill as the placeholder `~~knowledge base`, the `/architecture` skill tells Claude to search for prior Architecture Decision Records (ADRs) and design docs and to find relevant technical context. With a project tracker, written as `~~project tracker`, it tells Claude to link to related epics and tickets and to create implementation tasks.

Neither one is required. The README for the Engineering plugin, in the anthropics/knowledge-work-plugins repository, says that all commands also work standalone, where you paste code, describe your system or upload files.